An administrator lists her team's agent sessions on AWS and is puzzled: some that she knows have things attached show an empty `resources` array, while others show entries with only three fields.

This is how List Sessions for Managed Agents on Amazon Bedrock (beta) reports resources. The list shows only memory stores attached to a session, each reduced to a type tag and two IDs:

```json
{
  "id": "sesrsc_011CZkZB2nPq8yVxKdE4wQ1a",
  "memory_store_id": "memstore_01Wf3kQ8tZxB2mVr7HcJ4aNd",
  "type": "memory_store"
}
```

The `id`, prefixed `sesrsc_`, identifies the resource itself, while `memory_store_id`, prefixed `memstore_`, identifies the attached store. A session whose resources are all of other kinds has an empty list here. To read every resource in full, she retrieves the session. To find sessions that use one particular store, she passes the `memory_store_id` query parameter.